Yusuf runs a nightly job that asks an agent to tidy a documentation site. To decide when the work is done, his script waits for the word "finished" in the output, and he estimates the expense of each run in a spreadsheet.

The Claude Agent SDK (Python and TypeScript) provides a proper end signal. Its loop ends when Claude produces a response with no tool calls. The SDK then yields a final `AssistantMessage` with the text response, followed by a `ResultMessage` with the final text, token usage, cost and session ID. Yusuf can watch for the `ResultMessage`, record its cost and usage, and check its `subtype` and `is_error` fields to learn whether the task succeeded, failed or hit a limit. A few trailing system events, such as `prompt_suggestion`, can arrive after it, so his script should iterate the stream to completion.